A scientist who feels stuck on a research project is advised to fix just one parameter, a single defining choice like the system or the tool, and let resourcefulness emerge. The reasoning is that constraints focus creativity instead of limiting it, as shown by the innovation that followed Illumina's many-short-reads approach to next-generation sequencing. This is the lesson of the Illumina example in the Parameter Fixation Strategy, part of the scientific-problem-selection skill in Anthropic's Bio-Research plugin.